A fantasy-football advisor falls back to a second model when its primary is unavailable, and the team asks whether summarized conversations survive the move. Acceptance and verification have different rules.

An on-demand `compaction` block on the Claude API (beta `compact-2026-09-04`) is accepted by any model supporting the beta, with any later `system` or `tools`. The thinking in the kept turns, those left unsummarized, verifies only when three conditions hold:

- The current model can read that thinking.
- Every compaction request since the thinking was produced ran on a model with preserved thinking.
- `system` and `tools` remain what the compaction request had. A `defer_loading: true` tool that nothing has referenced is exempt.

An accepted block therefore does not prove the kept reasoning is still valid, so the team checks the fallback model against each condition.